While writing the system prompt for a library-cataloguing agent, a developer drafts a long list of cases: what to do if notes fail to upload, fail to load, or clash with another session's edits. Which of these will the agent ever see?

None of those three. In a Claude Managed Agents (beta) self-hosted sandbox, saved notes live in memory stores that the `EnvironmentWorker` downloads and syncs. Exactly one kind of memory error reaches the agent: the tool error that `write` or `edit` returns when it refuses a change under the directory of a store attached with `access: "read_only"`.

Mount failures and background-sync failures are logged and aren't reported to the session. A sync conflict produces a logged warning while the agent's call succeeds. The prompt can handle the read-only refusal, and the remaining cases belong in monitoring of the worker's logs.